**What is this "[system prompt content not shown]" message?**

*The first record in my Cowork transcript from the Claude Compliance API has role `user` and that odd text. Did the user type it?*

They didn't. Local session transcripts, available to Claude Enterprise organizations, never return the system prompt, and this marker message takes its place. The relevant fields look like this:

```json
{
  "role": "user",
  "provenance": { "type": "synthetic_marker" },
  "content": [
    {
      "type": "text",
      "text": "[system prompt content not shown]",
      "truncated": true
    }
  ]
}
```

The `synthetic_marker` provenance lets you tell it apart from a real prompt. Expect it normally once per session. Don't require it in your parser, though: a session with no available content has no marker at all.